**Q: I've read that a serious RAG system has to include keyword search and a reranker. We handle lots of queries on a tight budget. Do we need all that?**

Probably not. For high-volume, cost-sensitive use, the Claude Cookbook guide "Enhancing RAG with contextual retrieval" (September 13, 2024) recommends contextual embeddings alone, which add context to each chunk before embedding. It says they give the best performance-to-cost ratio for most production RAG systems: 92% Pass@10 on its codebase dataset (the correct chunk in the top 10 results), with only one-time ingestion costs. Hybrid BM25 search, which needs Elasticsearch, and reranking, which adds per-query charges, are for cases where an extra 2-3 percentage points of precision justify the added infrastructure or query costs.